`budget_tokens` is a parameter of extended thinking in the Claude API. Claude 4.7 and later models do not accept it: a request that sets `budget_tokens` gets a 400 error. When migrating to one of these models, remove the parameter. The configuration to use on Claude 4.6 and later models is adaptive thinking, with effort controlling the depth of thinking.